**Q: I audited the JavaScript on my hand-built Claude hillclimb page and it makes zero requests. Isn't the CSP meta tag redundant at that point?**

No, because your audit covered only the code you wrote. The page also carries embedded material such as model output and case text, and the `Content-Security-Policy` meta tag exists so that nothing embedded can load anything from the network either. Keep it, with this value:

```
default-src 'none'; script-src 'unsafe-inline'; style-src 'unsafe-inline'; img-src data:
```

One consequence affects your own markup: `img-src data:` admits only `data:` URIs, so every image you want on the page has to be inlined that way by the script that builds it.